**I'm mapping out a Claude Platform MCP tunnel. At which hop on my side do MCP requests first become readable? I assumed cloudflared, since it's the first thing the traffic hits.**

The first readable point is the proxy, one hop after cloudflared. An MCP tunnel uses inner TLS, a TLS session that spans Anthropic's back end and the proxy container in your network and terminates at the proxy.

cloudflared (the outbound connector you run) and the tunnel edge (the Cloudflare servers it dials) sit between those endpoints on the wire, but they see only ciphertext. Once inner TLS ends at the proxy, the payload is readable and the proxy routes the request to your MCP server. MCP tunnels on Claude Platform are in research preview.